Logging code execution activity alongside token counts takes only the `usage` object of a Claude API response, because both are reported there. Consider this JSON fragment:

```json
"usage": {"input_tokens": 105, "output_tokens": 239, "server_tool_use": {"code_execution_requests": 1}}
```

The first two values are the input and output tokens. The nested value of 1 records use of Claude's code execution tool, and its full path is `usage.server_tool_use.code_execution_requests`.